**Devices and local access in the unified Claude experience**

The unified Claude experience, which combines Chat and Cowork for Claude Enterprise, lets work move across devices: a member can start a task in the desktop app and pick it up on web or mobile. Local access stays optional. Through the desktop app, members can link their computers so that Claude can work with local folders, local MCP servers, and applications. That access is governed by the organization's device policies and, for web, mobile, and scheduled tasks, by the Computer access setting.